**Q: Teammate says our Claude call failed because "the thinking validation caught an edited history." The message ends with `Extra inputs are not permitted`. Is he right?**

He isn't, if the 400 ends in `block_binding: Extra inputs are not permitted`. That is what the Claude API returns today when a request includes `thinking.block_binding` but lacks the beta header that goes with it. The error says nothing about your history, and it doesn't mean the preserved-thinking check ran (the check that compares a replayed thinking block with the `system` prompt, `tools` and messages that preceded it).

Send the header together with the field:

```http
POST /v1/messages
anthropic-beta: thinking-binding-controls-2026-08-01
```

Then rerun the request and read the response to learn whether any block really mismatched.